Fixing `each tool_use must have a single result` in the Claude Messages API starts with the older of two results that have no response from Claude between them. When that older one is the async call's first running result (`status: "running"`), look at the newer one:

* **The newer result is final:** keep it alone, in place of both results.
* **The newer result is also running:** remove it, keep the first result, and send the removed output after Claude's next response.

The error is a 400 `invalid_request_error`.